**Where hooks fit in adopting Claude Code subagents**

Hooks, which run automatically at points in Claude Code's lifecycle, are the most automated approach to subagent orchestration, according to Anthropic's April 7, 2026 subagents guide. The guide does not treat them as the starting point. It advises beginning with conversational prompts or CLAUDE.md instructions, noticing which requests keep recurring, and adding automation such as hooks later as workflows mature. It also says deliberate delegation produces better results than relying only on Claude's automatic invocation.